**My deployments were archived after I replaced an agent in Terraform**

*I swapped an agent for a new one with the Anthropic Terraform provider and repointed its deployments in the same apply. The plan said nothing about archiving them, yet they're archived. Is this a bug?*

That's how the provider behaves. Destroying or replacing an agent archives every deployment belonging to it, permanently, and `terraform plan` doesn't display that effect.

Repointing the deployments in the same apply doesn't save them. By default Terraform destroys the old agent first, and that step archives its deployments. A clean-looking plan is therefore no evidence that they're safe.

To keep deployments in future, split the work into two applies. Move them to the new agent in the first, and remove the old agent's resource block only after that apply has succeeded.